**What does an "outcome" do in Claude Managed Agents? I've only run ordinary chat sessions so far.**

An outcome changes a Managed Agents session from conversation into work. You state what "done" looks like by supplying a task description and a rubric, a Markdown list of gradeable criteria. The harness then runs a loop: the agent iterates on the artifact, the result is graded, and the agent revises. That cycle stops under one of three conditions: the artifact meets the rubric, the loop hits `max_iterations`, or it is interrupted. You start it by sending the session a `user.define_outcome` event. Managed Agents sessions are a beta feature, reached in the SDK through `client.beta.sessions.*`.